**When I override one built-in tool on a Managed Agents agent, do I identify it with `type` or `name`? I assumed `type` was mandatory, as it is on so many other objects.**

In this object it is the reverse: `name` is required and `type` is optional. Each item in the `configs` array of the `agent_toolset_20260401` toolset must set `name` to the tool's exact name. If you add `type`, it holds that same string. Overrides exist for `bash`, `edit`, `read`, `write`, `glob`, `grep`, `web_fetch` and `web_search`.

Both of these items are valid:

```json
[
  {"name": "grep", "enabled": true},
  {"type": "glob", "name": "glob", "enabled": true}
]
```

This applies to the Claude API's Create Agent endpoint (`POST /v1/agents`), a beta that requires the `managed-agents-2026-04-01` value in `anthropic-beta`.